An analyst preparing a briefing on AI in consumer hardware needs concrete numbers from a startup that has built a physical product on a language model. Vague statements about "faster development" will not fill her table.

Anthropic's customer case study on Gambit Robotics, the maker of an AI kitchen device that coaches home cooks, reports three results. With Claude, Gambit achieved about 97%+ successful recipe parses across its pipeline; in Gambit's device, Claude reads recipes and pulls out ingredients, steps, times and temperatures. Gambit wrote 90% of its code with Claude Code. And it had a working prototype within days of first integrating Claude. Co-founder Nicole Maffeo commented on that last point: "Claude made it possible to go from idea to working behavior remarkably fast." The analyst should attribute all three figures to Anthropic's case study.